# Troubleshooting Claude Science in Claude After Using the Desktop App

The entries below cover behavior that can surprise people who used the closed Claude Science desktop app and now work with Claude Science inside Claude.

## The Reviewer didn't run after a response

In the desktop app, the Reviewer ran by itself after responses, except on the Pro plan. In Claude, you start it yourself from the chat's activity panel. To have it run without starting it each time, turn on auto-review, keeping in mind that auto-review draws down your usage faster.

## My loaded data is gone after a break

The desktop app had persistent kernels. Claude Science in Claude also keeps your data loaded from one step to the next, but in the cloud that data may be cleared when a chat is idle. Use your own computer or cluster if the data needs to stay loaded longer.

## I can't edit a step in the notebook view

This is expected. After Claude runs code, the book icon at the top of the chat shows each step, and it takes the place of the desktop app's Notebook. You can't edit code or run it in that view. You can download it for Jupyter.

## I can't tell how full the context window is

The desktop app had a feature called Context usage. In Claude, once a chat grows long and Claude has summarized its earlier messages, select **Compacted conversation** to see how full the context window is.